**Questions and answers for a scientist whose project feels stuck**

These answers follow the Parameter Fixation Strategy reference in the scientific-problem-selection skill of Anthropic's bio-research plugin. In its terms, a fixed parameter is a project choice that must stay, and a floating one could change.

**What does it suggest for escaping a rut?**
Phase 8, the Unfixing Exercise, releases one parameter at a time. With question and tool kept, you ask which other systems could be studied and which would be easier, faster or more informative. With system and question kept, you ask which other methods exist and which are more mature, accessible or powerful. With system and tool kept, you ask which other questions would be more impactful or feasible.

**How do I read the result?**
If any unfixed version seems better than your original project, the reference concludes that you over-constrained it.

**My aim is to treat a disease. What should I hold fixed?**
For a scientist with a specific translational goal, the reference describes fixing the application and letting system and tool float. That enables trying multiple approaches and testing in different models. Its example statement is "I want to treat disease X; I'm open to any validated approach".

**What do I have at the end?**
The deliverable is a 2-page Parameter Strategy Document. Its first page, titled "Current State and Analysis," opens with a parameter inventory template. The table has rows for system, question, tool and application, and columns for current status, strategic rationale and flexibility.